**Q: Our company pays for the Claude API by invoice through Anthropic sales. I heard requests get cut off when the Team plan's included credits are gone. Should we expect an outage?**

Invoiced organizations follow a different rule. When your Claude Console organization is invoiced through Anthropic sales, whatever you use beyond the monthly API credits from a Claude Max, Ultra, or Team plan is billed as usual. The cutoff you heard about describes organizations that have run out of both included and purchased credits, where requests halt until the next monthly credits arrive. In your arrangement, the Team credits cover eligible usage up to their amount, and the remainder goes through your normal billing.